**An operator's questions about Keycloak and agent grants**

The operator of a self-hosted Claude Managed Agents deployment depends on a Keycloak realm that accepts the deployment's workload authorization grants and issues tokens for one MCP server.

**Can agents start work as soon as the realm is configured?**
No. The tests for accepting grants come before use, and the operator's tests are part of them.

**Which scope do I add in my scope test?**
Add `roles`. It is one of the client scopes that the administrator removes from the deployment's client during setup. The request must get `invalid_scope`.

**Is a separate test with another audience needed?**
The administrator's URL change covers it. Each client scope has an **Audience** mapper that holds the MCP server's URL. The administrator changes that URL in every scope's mapper, a test agent calls a tool, and the session's deployment log must contain `did not accept`. Once the URLs are restored, the same call must work.

**Can the test agent's user stay for next time?**
Delete it after any testing. The administrator adds it like any other agent's user but assigns the role of every scope, so whoever can start that agent's sessions holds every scope. The same steps add it again for the next round.

**How do I get an agent stopped?**
Name the Keycloak users to disable, and the administrator disables each one. Every agent and subagent has its own user. Access might not end immediately, because a token that Keycloak already issued can work for 5 more minutes. The exception is an MCP server that introspects the token each time.